Claude Managed Agents offers its cloud sandboxes, the isolated per-session Linux containers where agents run, through three platforms:

- Claude API: beta
- Claude Platform on AWS: beta
- Claude Models on Google Cloud (Anthropic managed): beta

The status is the same in each case, so selecting a platform from this list does not change the feature's beta standing. The required beta header is `managed-agents-2026-04-01`.